**Deferred revenue goes entirely under current liabilities in the finance plugin's balance sheet template, right?**

No, it appears in both liability groups. The balance sheet reference format in the financial-statements skill, from Anthropic's knowledge-work-plugins repository, shows "Deferred revenue, current portion" among current liabilities and "Deferred revenue, non-current" among non-current ones. The full current list is accounts payable, accrued liabilities, the current portions of deferred revenue, long-term debt and operating lease liabilities, and other current liabilities. Non-current liabilities are long-term debt, non-current deferred revenue, non-current operating lease liabilities and other non-current liabilities. Long-term debt and operating lease liabilities are therefore divided across the two groups in the same way as deferred revenue.